**`notifications/cancelled` on STDIO (SEP-2575)**

`notifications/cancelled` is the message that a Model Context Protocol (MCP) client MUST send to cancel an in-flight request on the STDIO transport, according to SEP-2575, a Final proposal created 2025-06-18 to make MCP stateless. The notification references the ID of the request being cancelled. An explicit message is needed because STDIO has a single shared channel and offers no per-request stream for the client to close. SEP-2575 is kept as a historical record, so implementers check the current MCP specification for binding rules.